**Pairing notes: one agent, two codebases (Claude Managed Agents in Java)**

A developer brought this request to a pairing session: her agent must change an API handler and the UI that calls it, and the two live in different GitHub repositories. She expected to need two Managed Agents sessions. Her colleague pointed out that one session can carry several repositories, provided each is given its own `mountPath`, the location where that repository appears. They settled on `/workspace/frontend` for `https://github.com/org/frontend` and `/workspace/backend` for `https://github.com/org/backend`.

Her existing code, written with the beta Managed Agents classes of the Anthropic Java SDK, passed a `BetaManagedAgentsGitHubRepositoryResourceParams` straight into `.addResource(...)` on `SessionCreateParams.builder()`. That method accepts the params object with no wrapper. A list of repositories is assembled differently: every element is first wrapped by `SessionCreateParams.Resource.ofGitHubRepository(...)`. They wrote it this way:

```java
import java.util.List;

var resources = List.of(
    SessionCreateParams.Resource.ofGitHubRepository(BetaManagedAgentsGitHubRepositoryResourceParams.builder()
        .url("https://github.com/org/frontend")
        .mountPath("/workspace/frontend")
        .authorizationToken("ghp_your_github_token")
        .build()),
    SessionCreateParams.Resource.ofGitHubRepository(BetaManagedAgentsGitHubRepositoryResourceParams.builder()
        .url("https://github.com/org/backend")
        .mountPath("/workspace/backend")
        .authorizationToken("ghp_your_github_token")
        .build()));
```

Their takeaways:

- The inner builder is unchanged from the single-repository case, with `url`, `mountPath` and `authorizationToken` set on each entry.
- The wrapper belongs to the list form, and `.addResource(...)` takes the unwrapped params.
- Any builder method they had not yet seen in Java would be looked up in the Java SDK repository, not guessed from cURL shapes or from another language's SDK.